A mobile developer, Lucien, asks Claude in Slack to list the team's recent Cloud Build runs. The request is refused even though IAM permits it and it only reads data.

The cause is **Block requests that mint new credentials**, on by default for Google Cloud identities in Claude Tag's federated agent access. With it on, Agent Proxy refuses every request to a long list of services, whether the service is named in the host or the path. The list includes Security Token Service, IAM, IAM Service Account Credentials, API Keys, Secret Manager, Cloud KMS, Cloud SQL Admin, AlloyDB, Cloud Build, Cloud Tasks, Cloud Scheduler, Workflows, Google Kubernetes Engine, Dataproc, Cloud Shell, and the Google Workspace Admin SDK (current behavior, may change).

To allow Cloud Build, Lucien's administrator must remove the identity, reconnect it with that checkbox cleared, and rely on IAM alone.